"Model Context Protocol" is the module on MCP in the Claude Academy course "Building with the Claude API". It begins with Introducing MCP, MCP clients and Project setup. The lessons that follow are Defining tools with MCP, The server inspector, Implementing a client, Defining resources, Accessing resources, Defining prompts and Prompts in the client. A quiz on Model Context Protocol completes the module.